**The `response` attribute of Cowork's `assistant_response` event**

`response` holds the model's response text on the `assistant_response` event, which Cowork exports through OpenTelemetry monitoring (Team and Enterprise plans; the event needs Claude desktop app version 1.17377 or later). It includes text output only, so thinking content is excluded. The text is truncated to 60 KB. When model response capture is disabled, the value of `response` is the literal string `<REDACTED>`.